`haiku` is the Claude Code alias for the fast and efficient Haiku model meant for simple tasks. In v2.1.293 it changed to resolve to Haiku 5.5 on the Anthropic API. That change named only the Anthropic API and no other provider. In versions before v2.1.154, `haiku` resolved to Haiku 4.5 on every provider.